`StopReason.Type` on `anthropic.BetaManagedAgentsSessionStatusIdleEvent` explains why a Claude Managed Agents session went idle, and Go code has to read it before deciding that the turn is over. When it equals `"requires_action"`, the session is waiting on the client, so the program stays on the stream. Any other value lets the loop exit. The field belongs to the beta surface of the Anthropic Go SDK.

```go
case anthropic.BetaManagedAgentsSessionStatusIdleEvent:
    if event.StopReason.Type != "requires_action" {
        break events // leaves the labeled stream.Next() loop
    }
    // otherwise the session is waiting on you: keep streaming
```